**Q: I just cloned the Claude Skills Cookbook and hit `ValueError: ANTHROPIC_API_KEY not found`. A friend got `Error: Skills feature requires beta header`. What are we each missing?**

The Claude Skills Cookbook's troubleshooting guide covers both errors. For yours, make sure you have copied `.env.example` to `.env` and added your key:

```bash
cp .env.example .env
# Edit .env and add your ANTHROPIC_API_KEY
```

Your friend needs to use the correct beta headers as shown in the notebooks. The cookbook lists three required ones and sets them on the client:

```python
from anthropic import Anthropic

client = Anthropic(
    api_key="your-api-key",
    default_headers={
        "anthropic-beta": "code-execution-2025-08-25,files-api-2025-04-14,skills-2025-10-02"
    }
)
```

These enable code execution, downloading generated files and the Skills feature, in that order.